The 130 people who guide and coach Curative's members were set to have their reach extended by agents, under a plan the health insurer had as of November 2026. This area of work is care navigation, and it was named as the next place the company intended to apply agents. The plan appears in "How Curative is building a national provider network with agents on Claude," published on claude.com on November 10, 2026 in the "How startups build with Claude" series.